Python f-strings carry real data into the prompts for Claude Skills in the Claude Cookbook notebook "Claude Skills for financial applications" (October 15, 2025). Values are computed or extracted first, then inserted through placeholders in the prompt text. For its executive presentation, the notebook calculates year-over-year (YoY) revenue growth in Python and formats it to one decimal place, as this shortened version of the prompt shows.

```python
q4_2024_revenue = 14500000
q4_2023_revenue = 12300000
yoy_growth = (q4_2024_revenue - q4_2023_revenue) / q4_2023_revenue * 100

executive_ppt_prompt = f"""
• Revenue: $14.5M (+{yoy_growth:.1f}% YoY)
"""
```